**Self-check exercises: Claude progress updates (beta)**

Progress updates are `thinking` blocks in which supported models, Claude Sonnet 5.6 and Claude Fable 5 among them, note what they are doing before a tool call.

**Exercise 1.** An agent on `claude-sonnet-5-6` must show the user a shell script partway through a turn. Can an update carry it?

*Answer.* Not faithfully, because update text is a summary. Provide Claude with a tool that sends the user a message, and let exact text such as code travel through that tool.

**Exercise 2.** A response stops on `stop_sequence` just after a tool result. What might its last block contain?

*Answer.* It may be a stand-in update for the work left undone. With thinking `display` set to `"updates"` or `"summarized"`, the text is exactly `This part of the response was interrupted before it finished.` With `"omitted"`, the block has no text. Stops on `max_tokens` and `model_context_window_exceeded` can end the same way. With Resumable Messages on, the block is absent.

**Exercise 3.** An equality test against that sentence fails under `display: "titles"`. Why?

*Answer.* That setting appends a newline to the sentence. Ordinary update blocks under `"titles"` contain at most one thinking title.

**Exercise 4.** Which platform offers the feature outside beta?

*Answer.* None. It is beta on Microsoft Foundry, on Anthropic-managed and Google-managed Claude Models on Google Cloud, on Claude Platform on AWS, on Amazon Bedrock and on the Claude API. Bedrock-runtime callers list `thinking-display-updates-2026-08-18` in the `anthropic_beta` array of the request body.

**Exercise 5.** Is it eligible for zero data retention (ZDR)?

*Answer.* Yes, although Covered Models have restrictions.